If the Claude shortcut on an Android home screen is not the size a user wants, pulling on its edges changes its dimensions. Nobody has to do this, since it is an optional adjustment made after placement. It applies to the Claude Android widget, the home screen item with chat, camera and microphone buttons that runs on Android 8.0 Oreo and newer.